A Claude Cowork skill is an encoded workflow that tells Claude how a team does something. Anthropic's deployment guide argues, on the subject of scale, that once an expert's workflow lives in a skill rather than in her head, it stops being tribal knowledge and becomes organizational infrastructure. The guide says consistency improves because everyone runs the same playbook, and that the playbook compounds as the team refines it.